**How to turn on MCP Tasks in a Claude Managed Agents session**

An MCP Task is a background job in which an MCP server carries out a long call for an agent in Claude Managed Agents. The feature is in beta, and these steps cover what to check and what to set.

1. **Check the platform and model.** The beta is offered on three platforms: the Claude API, Claude Platform on AWS, and Claude Models on Google Cloud (Anthropic managed). It applies to eligible models.

2. **Check the MCP server.** The feature works with servers that support both the MCP Tasks extension and protocol version 2026-07-28, so confirm that yours supports the two.

3. **Enable async tools at session creation.** When you create the session, set `async_tools` to `{"type": "enabled"}`. The field and its value look like this:

```json
"async_tools": {"type": "enabled"}
```

Session creation is the point at which this setting is made, so include it with the request that creates the session.

4. **Keep using the agent.** Once the server is running a call as an MCP Task, you can go on sending messages. The agent replies and continues its work while the job proceeds, and the job can last as long as 24 hours.

5. **Let the result arrive.** When the MCP Task completes, what it produced goes back to your agent.